The gerund form is a verb with -ing added, such as "testing" or "writing". Anthropic suggests considering it when naming Agent Skills, because such a name clearly describes the activity or capability that the Skill gives Claude. Five good examples follow the pattern:

- `testing-code`
- `writing-documentation`
- `managing-databases`
- `processing-pdfs`
- `analyzing-spreadsheets`

Each is written in lowercase with a hyphen, which also satisfies the character rules of the `name` field in `SKILL.md`.